Outlines and case briefs in Anthropic's claude-for-legal law-student plugin use the format that the student already works in, which is why existing outlines should be handed over during setup. The same setup step records whether the student prefers drill-me or explain-to-me learning, a setting that can be changed for any given session. That step is the cold-start interview:

```
/law-student:cold-start-interview
```